**Questions and answers about Hex in the Claude marketplace**

*Which tools come with the Hex plugin for Claude?*

There are four. Three have "thread" in their names: `create_thread`, `get_thread` and `continue_thread`. The fourth, which appears first on the Hex listing, is `search_projects`.

*What can someone do with the plugin?*

The Hex listing describes two uses in a single sentence: "Find Hex projects and answer questions with the Hex agent." A user can therefore look for projects in Hex, and can get questions answered with the Hex agent.

*What does the plugin connect Claude to?*

It connects Claude to the user's Hex workspace. The stated reason for making that connection is to get data insights directly in Claude.

*Where is the Hex plugin listed?*

Hex appears among the plugins in the Claude marketplace, at claude.com/marketplace/plugins/hex. That page shows the name Hex, the tagline "Answer questions with the Hex agent," a link labeled "Add to Claude," a short description and the list of tools.

*Which agent does the listing name for answering questions?*

The agent named is the Hex agent. It is mentioned twice on the Hex listing, once in the tagline and once in the description, where it follows the mention of finding Hex projects.

*How many of the Hex plugin's tool names mention projects?*

Only `search_projects` does, out of the four tools that the plugin provides.